**`BetaGoogleManagedProjectStorageFailedCheck`**

`BetaGoogleManagedProjectStorageFailedCheck` describes one check that a customer-owned Cloud Storage bucket failed during verification for Claude on Google Cloud's Agent Platform. The Claude API's beta Get Google-Managed Project Data Controls endpoint returns these objects in a storage region's `failed_checks` array. Each has three fields: `check` says which check failed, `message` says what failed and, where you can fix it, what to change, and `role` gives the kind of access of the Anthropic account concerned, or `null`.